**Q: My understanding is that `disableSideloadFlags` stops users from adding MCP servers to Claude Code altogether. Correct?**

Only partly. For MCP servers, this managed setting acts on the `--mcp-config` flag, which it rejects unless every server in it is an in-process `type: "sdk"` entry. It still accepts a `--mcp-config` server whose name you list in the `allowedMcpConfigFlagServers` setting, and a session with that server runs without `--plugin-dir` plugins.

Three other routes stay open: `.mcp.json`, the `claude mcp add` command, and servers that a local Agent SDK application adds with the `setMcpServers()` method. `disableSideloadFlags` restricts none of them, so pair it with the `allowedMcpServers` setting.